The `Archive` method on `client.Beta.Agents` is how the Go SDK archives an agent in Claude Managed Agents (beta). It is called with a context, the ID of the agent, and an `anthropic.BetaAgentArchiveParams{}` value that can be left empty. Two values come back; the code below discards the first with `_` and checks the error. Here `agent` is an agent object created earlier, and `err` is already declared.

```go
_, err = client.Beta.Agents.Archive(ctx, agent.ID, anthropic.BetaAgentArchiveParams{})
if err != nil {
    panic(err)
}
```